Every example that the developer of a lost-and-found service for transit riders has seen uses an Opus model. The service, though, is built on `claude-haiku-5-5`, and it has to turn messages such as "left a green umbrella on the 14 bus" into item, color and route fields.

The feature that fits is structured outputs, which make Claude's response follow a JSON schema sent with the request. It is stable and is not limited to Opus. The supported Sonnet models are `claude-sonnet-5-6`, `claude-sonnet-5-5`, `claude-sonnet-5` and `claude-sonnet-4-6`. The supported Haiku models are `claude-haiku-5-5` and `claude-haiku-4-5-20251001`.

With the Anthropic Python SDK, where `client = anthropic.Anthropic()`, `LostItem` is a Pydantic class with those three fields and `message` holds the rider's text:

```python
response = client.messages.parse(
    model="claude-haiku-5-5",
    max_tokens=4096,
    output_format=LostItem,
    messages=[{"role": "user", "content": f"Extract item data from: {message}"}],
)
```